Someone writing the team wiki for a board game price guide is comparing the old and new ways that Claude can look things up online. The table has a row for data retention with empty cells.

Here is what fills them. The Claude API's web search tool is eligible for Zero Data Retention (ZDR), with restrictions applying to Covered Models. The newer versions carry an exception: by default, `web_search_20260209` and later are not eligible for Legacy ZDR, EFS ZDR or HIPAA readiness. The reason is dynamic filtering, where Claude runs code to filter search results before they reach the context window, and these versions use it by default. Dynamic filtering can be turned off by setting `"allowed_callers": ["direct"]` on the tool:

```json
{
  "type": "web_search_20260318",
  "name": "web_search",
  "allowed_callers": ["direct"]
}
```